A `role: "system"` message can carry tool additions and removals on Claude Fable 5.2 through the beta feature called mid-conversation tool changes. The `tools` parameter stays untouched, which helps keep the history append-only for the prefix check, the API test that nothing before a thinking block has changed. Send the `inline-tools-2026-09-15` beta header on the Claude API, Claude Platform on AWS, Claude Models on Google Cloud (Anthropic managed), and Microsoft Foundry. A second header, `mid-conversation-tool-changes-2026-07-01`, handles changes that name a tool by reference, on the platforms that support it.